Claude Fable 5.1 responds well to explicit direction about what a compaction summary has to retain. Compaction condenses a long conversation into a summary so that the work can continue in a new context window. Whether a developer must write that direction depends on where compaction happens. Server-side compaction already tells the model what to keep. An application that compacts on the client side should send its own summarization instruction, and Anthropic offers wording for that purpose.